Nobody on your team recognizes one of the certificate authorities (CAs) shown on your Claude Enterprise MCP tunnel's page. It might be an old CA that an install still serves, so that possibility gets ruled out before anything else, as the opening check of Revoke an unused certificate, which you follow with an Owner. An entry that survives the check without an explanation calls for more than removal. Even with the CA revoked by the Owner, you also follow the steps to respond to a compromised MCP tunnel.